Which caller counts as expected when something assumes the IAM roles made for your Enterprise Frontier Safeguards bucket on Claude Platform on AWS (beta)? Only the Anthropic AWS account that your setup file named, and that holds for every `AssumeRole` call. A call from anywhere else should be raised with your Anthropic account team. In setup files that come from the Claude Console, the named account is `804820989669`.